Forty turns into planning a wedding, a user of an event-planning app upgrades to the premium tier. The app now wants Claude to follow extra concierge instructions and to reason more carefully. The current code rewrites the system prompt and raises `effort` at the top level of the Claude API request, and both edits invalidate the prompt cache, so the affected prefix is written again.

Each change has a form that travels inside the messages and leaves the cached prefix in place. New instructions go in as a mid-conversation system message, with the original system prompt untouched. The new effort level goes in through per-message effort, a beta feature, with the top-level setting untouched.

Not every model accepts both forms. The developer should check support for each one separately on the model that the app runs.